**Which algorithm signs a Cobrowse token**

To sign the token that authenticates a customer or an agent in a Zoom Cobrowse session, a developer uses the HS256 algorithm. The token declares this choice in its header, where `alg` names the algorithm and `typ` marks the token as a JWT (JSON Web Token). The Zoom plugin's Cobrowse SDK authorization reference gives that header as follows.

```json
{"alg": "HS256", "typ": "JWT"}
```